**Turning down a connector request, optionally with a block**

An organization may want to refuse all the members waiting on a directory connector, and it may also want to stop members from asking for that connector again. The beta Claude API handles both in one endpoint. The denial covers every waiting member, and using `block` adds a block on the connector that ends further asking. This is Deny Connector Request:

```
POST /v1/organizations/connector_requests/{directory_connector_id}/deny
```